**`--prompt-args` in the MCP Inspector CLI**

`--prompt-args` supplies `key=value` arguments to `--method prompts/get` in the MCP Inspector CLI, as an optional companion to the required `--prompt-name`. Prompt arguments are always strings, so every value is sent verbatim: `price=1.50` sends `"1.50"`, and `q=` sends the empty string `""`. In the example, `<server>` is the server target and `myprompt` is a placeholder prompt name.

```bash
mcp-inspector --cli <server> --method prompts/get --prompt-name myprompt \
  --prompt-args price=1.50
```